**Preserving the exception type of a connect timeout**

A connect timeout in the Anthropic SDK for Python's aiohttp-backed transport keeps the type that upstream httpx-aiohttp gives it, `httpx.ConnectTimeout`. Anthropic PBC had remapped `aiohttp.ClientConnectionError` to `httpx.ConnectError` in the vendored `transport.py`, and alongside that change the `AIOHTTP_EXC_MAP` mapping gained an entry that upstream lacks. That added entry sends one exception to `httpx.ConnectTimeout`, namely `aiohttp.ConnectionTimeoutError`.